**The code execution tool for tabular data**

The code execution tool on the Claude API can serve as an efficient path to tabular data. With a CSV mounted into the tool, the model queries the file in a sandbox, and only the code and its output reach the context. That keeps the rest of the table out of the input tokens. The approach can add an extra call or more tokens downstream, so an eval should confirm that it suits the workload.